`inferenceGatewayOidcAuthFlow` set to `browser` makes Claude Desktop on 3P run the gateway's identity provider sign-in in the system browser. The administrator registers this redirect URI with the identity provider:

```
http://127.0.0.1:<port>/callback
```

For Microsoft Entra, the URI to register is `http://127.0.0.1/callback`. The key itself is deprecated in favor of `inferenceIdpAuthFlow` with `inferenceIdpOidc` once the whole fleet runs a release that reads them, though it keeps working with no end date set.